Not every helper script at a weather-station hobby site is written in Python. Its developer wanted Claude to draft small programs in whichever language each contributor preferred, working inside Anthropic's sandbox. When he first tried this in mid-2025, the sandbox handled Python alone, so he shelved the idea.

The sandbox in question was the code execution tool, which Anthropic first launched in beta on May 22, 2025 to let Claude run Python code in a secure, sandboxed environment. On September 2, 2025, Anthropic launched v2 of the tool in beta. That version replaced the original Python-only tool with Bash command execution and direct file manipulation capabilities, including writing code in other languages. The developer's way forward was to use v2 in place of the original tool, keeping in mind that v2 launched as a beta.